# Which Check Comes First? A Decision Guide for Zoom Video SDK for Web Features

Several features of the Zoom Video SDK for Web have a matching check on the `Stream` object, which handles media operations. The method names here come from the API reference in the partner-built Zoom plugin in anthropics/knowledge-work-plugins.

**For high resolution video,** call `isSupportHDVideo()` for a boolean answer, or `getVideoMaxQuality()` for a `VideoQuality`. That enum runs from `Video_90P` (0) through `Video_180P` (1), `Video_360P` (2) and `Video_720P` (3) to `Video_1080P` (4).

**For several videos at once,** `isSupportMultipleVideos()` returns a boolean and `getMaxRenderableVideos()` returns the maximum as a number. `isCapturingVideo()` reports as a boolean whether video is being captured.

**For a virtual background,** test `isSupportVirtualBackground()`. The background is set with `updateVirtualBackgroundImage(image)`: `'blur'` blurs it, an image URL supplies a custom picture, and `undefined` removes it. `previewVirtualBackground(canvas, image)` and `stopPreviewVirtualBackground()` start and stop a preview. `getVirtualbackgroundStatus()`, spelled with a lowercase "b", returns a `VirtualBackgroundStatus`.

**For a processor,** three boolean checks exist: `isSupportVideoProcessor()`, `isSupportAudioProcessor()` and `isSupportShareProcessor()`. `createProcessor(params)` returns `Promise<Processor>`, and `addProcessor(processor)` and `removeProcessor(processor)` return `Promise<"">`.

**For a screen share,** the boolean from `isStartShareScreenWithVideoElement()` indicates whether a video element or a canvas should be used. `startShareScreen(canvas, options?)` begins the share, and `pauseShareScreen()`, `resumeShareScreen()` and `stopShareScreen()` control it afterwards.

```typescript
if (stream.isSupportVirtualBackground()) {
  stream.updateVirtualBackgroundImage('blur');
}
```